**Reference map: Managed Agents resources, from the SDK and from the audit**

Claude Managed Agents (beta) has four resource families that come up both when you write code and when you audit a deployment: agents, environments, sessions, and vaults.

| Resource | SDK calls | Read by `managed-agents-secure` |
| --- | --- | --- |
| Agents | `client.beta.agents.*` | The agent whose ID you supply |
| Sessions | `client.beta.sessions.*` | That agent's recent sessions |
| Environments | `client.beta.environments.*` | The ones in use |
| Vaults | `client.beta.vaults.*` | The ones in use |

**In application code.** Managed Agents requires the beta header `managed-agents-2026-04-01`. Every call in the middle column carries it automatically, so code written against those SDK namespaces needs no line that sets it. The first two rows divide the work in a fixed way: `model`, `system`, and `tools` live on the agent, which is created once and referenced by ID, while a session is started for every run.

**In an audit.** `/claude-api managed-agents-secure` is a subcommand of the `claude-api` skill bundled with Claude Code. It begins by fetching the guide "Secure your Managed Agents deployment". With the guide in hand, it reads the agent and its recent sessions, plus one item missing from the table: the agent's scheduled deployments. It also reads the environments and vaults that these use.

**How the audit gets access.** The skill reads the agent with the `ant` CLI. That makes CLI setup a prerequisite, and the setup must target the agent's own workspace. The CLI quickstart shows how.